Memory is tight on the microcontroller that Darnell, a retired electrician, uses for his desk light. He worries that receiving files from the Claude desktop app means holding each whole file in RAM, and he wonders whether his subfolders will come across too.

Folder push in the Hardware Buddy BLE protocol (REFERENCE.md, anthropics/claude-desktop-buddy) avoids the first problem. The desktop base64-encodes each chunk of a file and waits for the device's ack, its acknowledgment message, before sending the next one. Because the exchange is sequential, Darnell's firmware can decode each chunk and append it, with no need to buffer whole files.

Subfolders won't arrive. The desktop sends every regular file in the dropped folder, but it doesn't recurse into nested folders, and it skips dotfiles. Anything Darnell wants on the device has to sit at the top level of the folder under a name that isn't a dotfile.